`expires_at` is the field to compare against the current time when filtering Claude Files API results. An expired file keeps showing up in list responses for up to 30 days, and its metadata remains readable at `GET /v1/files/{file_id}` during the same window, with the timestamp in the past. To clear the entry sooner, delete the expired file, which removes its metadata immediately. In the Anthropic Python SDK:

```python
client.files.delete(file_id)
```